**Q: I want my Python MCP server to accept files that users send from Claude. How do I wire up the server itself?**

Use the low-level `Server` from `mcp.server.lowlevel`. This setup was run with `mcp` 2.3.0 and advertises uploads through the experimental `io.modelcontextprotocol/files` extension, which may change in breaking ways:

```python
from mcp.server.lowlevel import Server
from mcp.server.transport_security import TransportSecuritySettings

FILES = "io.modelcontextprotocol/files"

server = Server("example", on_list_tools=list_tools, on_call_tool=call_tool)
server.extensions[FILES] = {"upload": {}}
app = server.streamable_http_app(
    json_response=True,
    transport_security=TransportSecuritySettings(allowed_hosts=["mcp.example.com"]),
    auth=AUTH,
    token_verifier=TOKEN_VERIFIER,
)
```

You write the `list_tools` and `call_tool` handlers. `AUTH` is an `AuthSettings` from the SDK, and `TOKEN_VERIFIER` is your object with an async `verify_token` method. Keep both arguments, because without them a call with no token reaches your tool. Claude transfers files only for connectors that people add from the Connectors Directory.